**Where does this setting go? A sorting guide for Claude Managed Agents in PHP**

Settings in a Claude Managed Agents project have different homes. The table maps a need to its place when using the Anthropic PHP SDK, whose Managed Agents methods are under `$client->beta`.

| You want to set | It goes in |
|---|---|
| `model`, `system` or `tools` | The agent object |
| A different `model`, `system` or `tools` for one session | The `agent_with_overrides` form of that session's `agent` parameter |
| The environment type | `'type'` at the top of the environment's `config` |
| The networking type and its booleans | The `'networking'` array nested in `config` |
| Credentials for `new Client()` | `ANTHROPIC_API_KEY`, `ANTHROPIC_AUTH_TOKEN` or an `ant auth login` profile |

The first two rows are easy to blur. An override lasts for the session that supplied it and goes no further.

Rows three and four share one argument of `$client->beta->environments->create`:

```php
config: [
    'type' => 'cloud',
    'networking' => [
        'type' => 'limited',
        'allow_package_managers' => true,
        'allow_mcp_servers' => true,
    ],
],
```

Indenting shows that `'cloud'` describes the environment while `'limited'` describes its networking. Both `allow_` keys take booleans and belong inside `'networking'`.

The last row lives outside the code. Two of its entries are environment variables and the third is a login profile of the `ant` CLI. A client constructed with no arguments can resolve any of them.

A separate question is where the agent and environment definitions are written down. The recommended answer is version-controlled files that `ant apply` syncs. PHP create calls are for cases where provisioning must be done programmatically.